**What a missing `%APPDATA%\npm` means for MCP servers**

On a Windows system, the presence of `%APPDATA%\npm` shows that npm is installed globally. Its absence matters for Claude Desktop users, because a local Model Context Protocol (MCP) server may keep failing to start without a global npm install. The part that fails is the `npx` command, which Claude Desktop runs to launch servers such as the Filesystem Server. This command performs the global install:

```bash
npm install -g npm
```